**Is Resumable Messages limited to Anthropic's own API?**

*My team reaches Claude through a cloud provider. I figured resumption tokens only exist on the first-party Claude API.*

They exist on cloud platforms too. Resumable Messages, which lets one assistant turn pause and continue over several requests, is offered in beta on each of these:

- Claude API
- Amazon Bedrock
- Amazon Bedrock (bedrock-runtime)
- Claude Platform on AWS
- Claude Models on Google Cloud (Anthropic managed)
- Claude Models on Google Cloud (Google managed)
- Microsoft Foundry

The Bedrock options carry conditions. Neither one offers Resumable Messages in AWS GovCloud, and bedrock-runtime supports it only through InvokeModel, not Converse. On a cloud platform, authenticate with that platform's credentials.